The EFS and Enterprise Data Controls terms on Claude Platform grant two things when an organization accepts them. One is Enterprise Frontier Safeguards (EFS), the beta Zero Data Retention offering for eligible organizations that use Claude's most capable models. The other is Enterprise Data Controls, which allows a customer-managed key or turning off Anthropic Human Review on Anthropic-managed storage. Accepting the terms gives EFS access only to organizations that don't process protected health information (PHI).